Seeing this line in a Claude Cowork task means an upload to GitHub was stopped:

```text
remote: Cowork blocked this request: only git clone, git fetch and plain downloads from GitHub work here, not git push, other uploads or Git LFS. To push or upload, use a terminal on your own computer.
```

It's the output of a blocked `git push`. To get the changes pushed, have Claude make them in a folder connected to the task, open that folder in your own terminal, review them, then commit and push.